# Configuration review: a Claude app in OneLogin

An administrator of a Claude Enterprise plan submitted these OneLogin settings for review. The goal is SAML single sign-on plus SCIM provisioning, which is offered on Enterprise plans and eligible Console organizations only.

| Tab | Setting | Submitted value |
|---|---|---|
| Configuration | Audience (EntityID) | Copied from the WorkOS setup flow |
| Configuration | ACS (Consumer) URL | Copied from the WorkOS setup flow |
| Configuration | ACS URL Validator | Empty |
| Configuration | SAML initiator | Service Provider |
| Configuration | SAML nameID format | Not set to Email |
| Provisioning | Enable provisioning | On, with SCIM Base URL and Bearer Token entered |
| Provisioning | Actions | Create user only |
| Provisioning | Entitlements, email attribute | A different field from the SAML one |

**Validator.** The Configuration tab takes three values from the WorkOS setup flow in the Claude organization's settings, and one is missing. Fill in ACS URL Validator with a regex or an exact match of the ACS URL.

**Initiator and nameID.** Service Provider is the right SAML initiator. The nameID format needs to change to Email.

**Provisioning actions.** The SCIM Base URL and Bearer Token from the WorkOS flow are in place, but Delete user and Update user should be enabled along with Create user.

**Email mapping (critical).** SAML and SCIM must send an identical email value to Claude. Remap the email attribute in Entitlements to the OneLogin field that SAML uses, then click "Save". When logins fail after provisioning, this mismatch is the issue to check.